**How do I see which organizations my Compliance Access Key covers?**

*Quick one: what's the call, and what comes back?*

Call the List organizations endpoint of the Claude Compliance API, using a Compliance Access Key with the `read:compliance_org_data` scope:

```bash
curl "https://api.anthropic.com/v1/compliance/organizations" \
  -H "x-api-key: $ANTHROPIC_COMPLIANCE_ACCESS_KEY" \
  -H "anthropic-version: 2026-10-21"
```

It returns every organization the key covers. The `data` array holds organization records ordered by `created_at` ascending, so the oldest comes first. Each record has `uuid`, `name`, `created_at`, and `organization_type`. Alongside `data` you get `has_more` and `next_page` for pagination:

```json
{
  "data": [
    {
      "uuid": "91012d09-e48b-438e-a489-1bebfd8fa6f9",
      "name": "Acme Engineering",
      "created_at": "2025-06-01T10:00:00Z",
      "organization_type": "claude_enterprise"
    }
  ],
  "has_more": false,
  "next_page": null
}
```